The `main.py` in the Claude Buddy app bundle, which the m5-onboard skill of Anthropic's cwc-makers plugin installs on M5Stack devices, joins a hard-coded event WiFi network on every boot. The SSID is `cardputer`, and the credentials are kept in `buddy/device/wifi_event.py`. The result is shown on the LCD before the launcher menu appears. The connection is best-effort, so the launcher always continues even when it fails. Outside the event, the skill says to edit `wifi_event.py` or remove this call from `main.py`:

```python
_connect_wifi_with_splash()
```